**plugin-settings skill (plugin-dev toolkit)**

The plugin-settings skill is one of seven skills in plugin-dev, Anthropic's toolkit for developing Claude Code plugins. It teaches a configuration pattern built on a file named `.claude/plugin-name.local.md`. That file has two parts: YAML frontmatter, followed by a markdown body. The toolkit recommends the skill in three situations: when making a plugin configurable, when storing state separately for each project, and when implementing user preferences.